**Q: We created several scheduled deployments with the server API key on our self-hosted Claude Managed Agents install. What can their runs access, and will rotating the key break or stop them?**

On a self-hosted server, the credential that creates a scheduled deployment sets the access of its runs. With the server API key, the runs have an administrator's access. That differs from a person's sign-in, which gives runs only the default access of the `user` role.

Replacing the key doesn't interrupt them: the runs continue afterward. This also means that rotation is not a way to shut those schedules off. If you need one to stop, an administrator can pause or archive it, since administrators can do that to anyone's scheduled deployment.